**`transcripts[].object_key` in the Safety Case file**

The `transcripts[].object_key` field in a Safety Case file gives the location of a message's Transcript. It's useful when you still can't read a flagged message through the Safety Cases API. If the workspace has a Case bucket, look for the Transcript in that bucket at the location the field names. When there's no Transcript, use your own logs.